Before a rollout, network engineer Sofia is asked which addresses to open in the company firewall so that employees can have Claude make presentations and mockups. The company runs Claude Desktop on third-party (3P) with `disableNonessentialServices` on.

For Design and Slides, the features that produce designs and slide decks, Sofia doesn't need to allow any hosts, apart from two exceptions. The first is the organization's plugin marketplace, if it provides design systems, which are the brand and style templates that Claude follows. The second is the video sites, if users play videos on slides.

The `disableNonessentialServices` setting can stay on, because Design and Slides work with it, though without videos. As long as her company keeps that setting and provides a design system, the plugin marketplace is the one host on Sofia's list.